Whether a business is a sole proprietor, an S-corp or another type is marked as an assumption and not as a confirmed detail when Claude drafts a quarterly estimated tax summary. That flagged line appears alongside two profit figures: year-to-date net profit with the dates it covers, and an estimate of annual net profit annualized from it. Together they form the YTD snapshot section specified by the tax-season-organizer skill in Anthropic's Small Business plugin.